**Briefing: what the `data-consolidate` skill hands back**

*Scope.* `data-consolidate`, a skill in Anthropic's Claude for Manufacturing plugin, reads a plant's exports and connected systems, joins them and hands back files. It writes nothing back to any system of record. Step 8 of its workflow emits two deliverables.

*The consolidated dataset.* This is a single queryable workbook whose layout follows `../../shared/contracts/consolidated-dataset.md`, with one tab per input entity. The `inventory` tab holds on-hand stock by part and location rather than a single total on `parts`. An `ncrs` tab appears where a nonconformance report (NCR) export was read, and `routings` and `operation_actuals` appear where those sources exist. The skill describes XLSX as "the v1 writer, not a commitment"; the shape of the dataset is the contract.

*The data quality report.* It is rendered as an HTML page in the house artifact style, `../../shared/artifact-style.md`. The page uses a freshness banner, stat tiles for rows in versus rows joined, a status pill for each mismatch class, and a proposal block for anything awaiting a yes. Each class carries its plain-language name with the number in brackets, as in "Format drift (class 2)", followed by its count, example rows and the number of records that would join if the fix were applied.

*Delivery.* The skill instructs Claude to print every document it produces in the reply, in full, on the grounds that a document only on disk has been neither seen nor checked. An extra copy saved as Word or Excel is fine, but never as `.txt`, and a file never stands in for the reply. Records passed to another skill are saved and summarised instead of pasted as raw YAML. When an approval needs a name, Claude asks for it and does not take it from the account.